A robotics club mentor has flashed a student's Bluetooth gadget but can find nothing in Claude for Windows that connects to it. The reason is that the Hardware Buddy BLE bridge, the link between the Claude desktop app and Bluetooth LE devices, is off by default. In Claude for macOS or Windows it is turned on in three steps:

1. Choose **Help → Troubleshooting → Enable Developer Mode**, which adds a **Developer** menu to the menu bar.
2. Choose **Developer → Open Hardware Buddy…**, which opens the pairing window.
3. Click **Connect** and pick the device from the scan list.

On first use the operating system prompts for Bluetooth permission, so the mentor should expect that dialog the first time.